**I thought `fqdnGke` was the default policy with a hostname filter layered on top. Can I list any vendor domain safely, then?**

It isn't layered that way. In the `cma-sandboxes` Helm chart for Claude Managed Agents (beta), `fqdnGke` has no list of blocked ranges at all, unlike the default mode. Whatever address a listed name resolves to is allowed, so include only hosts whose DNS you trust.

The mode is available on GKE with Dataplane V2. To enable it, set `egress.mode` to `fqdnGke` and put the host names in `egress.fqdnGke.hosts`:

```yaml
egress:
  mode: fqdnGke
  fqdnGke:
    hosts:
      - api.anthropic.com
```

Sandboxes can then connect only to port 443 on those hosts. A sandbox can still send data out inside DNS lookups.